**If my Claude Code dynamic workflow fans out to 200 subagents, do all 200 run at the same time, or does it fail?**

Neither. The dynamic workflow runtime in Claude Code keeps up to 16 agents running concurrently, and fewer than that on machines with limited CPU cores. When the orchestration script plans more work than the concurrency limit allows, the extra work is queued until a slot frees up. Your 200 subagents would therefore run at most 16 at a time, with the rest waiting their turn. There is also a separate ceiling on the total: a single run is capped at 1,000 agents, so 200 fits within it.